**Redact and the current head of a live memory**

Redact, the operation that scrubs content from a memory version in a Claude Managed Agents memory store (beta), does not work on a version that is the current head of a live memory. The head is the latest version of a memory that still exists. Two routes lift the restriction: write a new version of the memory, or delete the memory. After either step, the old version can be redacted.